Every release, a QA lead spends an afternoon clicking through Postman, tidying up his team's saved API material by hand. He wonders whether he could describe the chores in a prompt and let an AI carry them out.

The Postman connector's listing in the Claude marketplace addresses this directly. According to the listing, "With Postman's MCP server, you can prompt AI to automate work across your Postman collections, environments, workspaces, and more." The user writes a prompt, and the work is done through tools that the connector provides. Those tools cover the three areas the listing names, with examples including updateCollection, updateEnvironment and updateWorkspace. Tools for folders, requests and responses appear in the list as well. To start, the QA lead would use the listing's "Add to Claude" button.